**Will Anthropic see the reply your team wrote?**

Having answered a safety case about a chemistry-simulation tutor, a reviewer wonders two things: whether Anthropic can see the reply in the company's bucket, and whether Anthropic could edit it. An engineer nearby adds a third: can Anthropic open the conversation copies stored alongside?

Enterprise Frontier Safeguards (EFS, in beta) draws these lines for a customer-owned bucket:

| Action by Anthropic | Possible? |
| --- | --- |
| Read Safety Cases | Yes |
| Read your Safety Case Responses | Yes |
| Write or change your Safety Case Responses | No |
| Read your Transcripts | No |

Transcripts are the readable copies of prompts and responses, and Anthropic's identities can't read them. On Amazon S3, Anthropic's reads of cases and responses go through the review role. The same limits hold on Google Cloud Storage. Neither Safety Cases nor Safety Case Responses contain prompts or responses.